# Annotated prompt: a museum brochure in which Claude accounts for every claim

A curator wants Claude to write a brochure from the museum's catalog notes without hallucinations, meaning text that is factually incorrect or inconsistent with the notes supplied. The lines are lettered for the commentary below.

```text
<notes>
{{CATALOG_NOTES}}
</notes>

(A) Draft a brochure for the ceramics exhibition using only information
from these notes, not your general knowledge.
(B) Cite a quote and its source for each claim.
(C) After drafting, review each claim and find a direct quote from the
notes that supports it. If you can't find one, remove that claim and
mark where it was removed with empty [] brackets.
```

**Line A** is external knowledge restriction. Claude is told explicitly that the provided documents are its only material and that general knowledge is excluded.

**Line B** asks for citations. With a quote and a source attached to each claim, the brochure is auditable, and the curator can trace a date or an attribution back to the notes.

**Line C** adds verification after generation. Claude searches for support claim by claim, and a claim with no supporting quote must be retracted. The empty brackets show where a removal happened.

**A second round.** The curator can continue with iterative refinement, in which Claude's output becomes the input to a follow-up prompt asking it to verify or expand on its previous statements. For example: "Here is your draft. Verify the dates in the second paragraph against the notes." A follow-up of this kind can catch and correct inconsistencies.

Some hallucinations can survive all four measures, so the curator validates critical details before the brochure is printed.